Developers at Gareth's web agency complain that edits their company policy had pre-approved in Claude Code no longer are. Gareth checks the grants and finds them well formed. The fault is in the list next to them:

```json
{
  "permissions": {
    "deny": 5,
    "allow": ["Edit(~/clients/**)"]
  }
}
```

In Claude Code v2.1.282 or later, while a `deny` or `ask` list under managed `permissions` can't be read at all, Claude Code withholds `allow` and `additionalDirectories`. This keeps grants from applying without the restrictions written beside them. The report names every withheld grant and the unreadable list, so Gareth repairs `deny`.

The `autoMode` block has a similar and somewhat broader rule. If `soft_deny` or `hard_deny` can't be read, or has lost even one invalid entry, Claude Code withholds that block's `allow` and `environment`.